**Why the approval page shows no organization**

A person linking to an app through Claude Platform OAuth linked billing, in beta, may find no organization to select. They might lack the Admin or Billing role everywhere, or belong only to organizations of a kind ineligible to link. Their sole organization might be the owner of the live app. The submitted user profile might also be tied to an organization outside their approval rights, which can surface as `user_profile_already_linked`. When they use the button back to the app, the redirect URI gets `error=access_denied`.